The Claude apps leave the choice to the user when several connected apps are relevant to a question. Anthropic's April 23, 2026 announcement on connectors, the links between Claude and outside services, said that if more than one connected app could help, Claude shows them all and lets the user choose. Anthropic added that the connectors are ranked by what is most useful to the user.